**Turning email action items into tracked tasks**

Action items buried in email can become tasks without manual entry in the email agent demo from the anthropics/claude-agent-sdk-demos repository, because the system is able to extract them from messages. Tasks keep a link to the email they came from. For work that should be added by hand, the user tells the agent something like "Create a task to review the quarterly report, high priority, due next Friday". Either way, the result lands in a Kanban layout with To Do, In Progress and Done columns, which is the demo's Task Board.